**Trying to shrink tool output to nothing**

A training team at a robotics company wants compact session transcripts for workshop examples. To strip out bulky tool content, their developer sets the size options to `0`, and the Claude Compliance API replies with a 400 `invalid_request_error`.

Those options are the truncation parameters `tool_use_input_max_bytes` and `tool_result_max_bytes`. Each accepts either a positive byte count or `-1`, which means the server maximum. A value such as `0` fails validation. The rule holds on both transcript endpoints, for local sessions (on users' machines) and remote sessions (in the cloud):

```text
GET /v1/compliance/apps/sessions/local/{session_id}/messages
GET /v1/compliance/apps/sessions/remote/{session_id}/messages
```

For short transcripts, the developer sends a small positive number instead:

```text
GET /v1/compliance/apps/sessions/remote/{session_id}/messages?tool_use_input_max_bytes=200&tool_result_max_bytes=200
```